# Checklist for the Organization Admin before accepting EFS terms

On Claude Platform, the person who accepts the terms for Enterprise Frontier Safeguards (EFS) is an Organization Admin. EFS is a beta form of Zero Data Retention (ZDR) for eligible organizations using Claude's most capable models. Work through these checks first.

- [ ] **Purpose.** This list is for an organization's own use of EFS. Offering EFS to your own customers has a separate starting path.
- [ ] **Governing agreement.** The beta is available under your agreement with Anthropic, for example the Internal use only terms, the Commercial Terms of Service and the Service Specific Terms.
- [ ] **Protected health information (PHI).** Acceptance on Claude Platform grants EFS access only when the organization doesn't process PHI. Having a Business Associate Agreement (BAA) with Anthropic makes no difference to that rule.
- [ ] **BAA plus Legacy ZDR.** A company holding both should use EFS in a new organization. It should not declare the current organization free of PHI, neither in the Verification Portal nor through the account team.
- [ ] **Listing.** Open the Programs page in the Claude Console at platform.claude.com/settings/programs. When **Enterprise Frontier Safeguards** is missing there, apply for it.
- [ ] **Eligibility.** Wait for Anthropic to confirm that the organization is eligible.

With every box checked, accept the terms from the Programs page, then follow the EFS setup guide written for your platform.

One rule continues after setup. EFS is not a HIPAA-eligible service and your BAA does not cover it, so nobody may send PHI to a workspace that uses EFS.